**Following the runtime clock through one Claude Managed Agents session**

A developer opens a Claude Managed Agents session on Claude Opus 5.6 at 9:00 and closes it at 11:00. Two hours pass on the wall clock, yet the runtime charge covers only one, because the $0.08 USD per session-hour rate accrues solely while the session's status is `running`.

- **9:00–9:40, `running`.** The agent edits code. Forty minutes are metered.
- **9:40–10:25, `idle`.** The agent waits for the developer's next message. Nothing accrues.
- **10:25–10:45, `running`.** Work resumes, and twenty more minutes are metered.
- **10:45–11:00, `idle`.** The session waits for a tool confirmation, again at no runtime charge.

The statuses `rescheduling` and `terminated` are likewise excluded. Metering is to the millisecond, so the charge follows the exact time spent `running`. One case needs care: a session with async tools remains `running` while other work continues, even if one tool call is waiting for your answer, and that time is billed.

Any code the agent executed during those two hours produces no container bill. Session runtime takes the place of the code execution tool's container-hour billing in Managed Agents, so container hours are never added to it.

Runtime is only one of two billing dimensions. The other is tokens, charged at each model's standard rates, with prompt caching multipliers working just as they do elsewhere and the cache read price varying from model to model. If this session used 50,000 uncached input tokens and 15,000 output tokens, Claude Opus 5.6's rates of $4 and $20 per million tokens give $0.20 for input and $0.30 for output. Adding $0.08 for the single running hour brings the bill to $0.58 USD at Anthropic's rates.